**Setting `otlpContentCapture` to an empty list**

Setting the `otlpContentCapture` device policy to an empty list turns content off in Claude Cowork's OpenTelemetry events (Team and Enterprise plans). The value is written as two characters:

```
[]
```

This matters for some older versions of Claude Desktop, which send content when the policy isn't set, including prompt text, Claude's responses, and tool inputs. Those versions change to metadata only once they update. The empty list stops the content before the update, but only on versions that support the policy.